# Decision guide: which way to stop Claude Code Review

Code Review, Claude's pull request review feature, can be turned off for one repository, for a whole GitHub organization, or everywhere, and a repository can also be removed. An Owner or Claude Ship admin makes each change in **Organization settings > Claude Ship** on claude.ai.

| You want to | Do this | Result |
| :- | :- | :- |
| Pause one repository and keep it listed | Click **Edit** on its row and turn off **Code review** | The table shows it as Off |
| Release one repository | Click **Edit** on its row, then **Remove repository** at the bottom of the dialog | Another Claude organization can set it up |
| Stop a GitHub organization | Click **Edit** on the organization's row and select **Off** | Repositories there that you added one at a time are turned off too |
| Stop everything | Turn off the switch under **Review** | The repository list stays, so you can switch it back on later |

Two exceptions affect the choice.

Removal is unavailable while the repository's GitHub organization is covered as a whole, meaning **Review runs** is set on the organization's row so that Code Review applies across its repositories. In that case, use the repository's **Code review** switch.

The switches don't block Claude Approvals. When a repository's **Code review** switch is off, or the switch under **Review** is off, a Claude Approvals policy can start reviews that are billed. Change the policy or turn off Approvals to end them. Code Review's spend limit applies to those reviews.